# When the feed check complains about setup, and when it stays silent

A paralegal at a small payments company installed the regulatory-legal plugin from Anthropic's claude-for-legal repository last week and skipped half the setup questions. She wonders whether her regulatory updates will quietly run on blanks without anyone telling her.

They won't. The plugin's reg-feed-watcher skill, which checks regulatory feeds and filters new items by how much they matter, takes three things from `~/.claude/plugins/config/claude-for-legal/regulatory-legal/CLAUDE.md`: the watchlist of regulators, the materiality threshold and the feed configuration. If a required value there is empty or still reads `[PLACEHOLDER]`, the skill directs Claude to flag it in the output "specifically, not generically", so she learns which value is missing.

Once she fills in the relevant values, the skill tells Claude to leave configuration out of the output altogether.